Keeping partial progress when an agent reached its turn limit was the job of phase retry, the last of three safeguards that Twilio's Michael Carpenter described adding after stall detection. Before it came sandbox mode, introduced for isolation, and before that came safety floors, which took the place of infinite budget defaults. Carpenter added them one after another while making the Feature Factory, the system he built with Claude Code, run autonomously.